**Q: Can I copy a refused request from my Claude batch verbatim, change only the `model` string, and resubmit? The history contains thinking blocks, if that matters.**

The thinking blocks aren't the problem: they can stay in the conversation history when you resend a refused Claude Message Batch request to another model. The part to review is the request's settings. They have to fit the second model, so changing `model` alone may not be enough. Go through them before the retry; Anthropic's "Settings to change in your own retry" guidance lists the fields to check. Do this whether the retry goes out in a second batch or as a normal Messages API request.